**Reasoning across boundaries in Booz Allen's security work**

Discovery turned into remediation sooner than one Booz Allen team had expected, as the model it used helped draft fixes and gather evidence for the engineers who owned the affected systems. The same model linked application behavior, configuration, identity, permissions and deployment context into coherent security hypotheses, an ability to reason across boundaries that the team's executive called surprising. Anthropic reported this in October 2026; the executive was Sahil Sanghvi, Booz Allen's Vice President of AI Engineering, and the model was Claude Mythos.